**Claude Tag threads in Slack channels**

A Claude Tag thread is the Slack thread where Claude works on a task after someone tags `@Claude` in a channel. Everyone in that channel can read it, and admins are included. A request written to Claude in such a thread is therefore visible to all channel members. For example, if Jordan asks Claude in `#launch-week` to pull together what is still open for a launch, each of the channel's members can read the question and Claude's answer.